# Design Note: How Far "Transport-Adjacent" Reaches in MCP

The Model Context Protocol (MCP) Transports Working Group (WG) has a mission with two objects: transport bindings and transport-adjacent protocol architecture. It evolves both so that implementations in local and remote deployments remain interoperable, scalable, reliable, and easy to operate. The second object deserves attention because it extends beyond any single binding.

**What the term includes.** Transport-adjacent architecture means message-flow concerns that span the whole protocol and that scalable, interoperable bindings require. The named examples are request association, per-request metadata, stateless operation, and migration away from legacy initialization and transport-session models.

**Where it stops.** The application-layer behavior of MCP primitives is out of scope. For tools, resources, prompts, tasks, agents, and events, the group does not decide application state, application-session meaning, task lifecycle, or event and subscription semantics. It coordinates only where one of those features depends on binding or message-flow behavior.

**Two similar-sounding pairs.** The words "session" and "state" appear on both sides of the boundary.

| In scope for Transports | Out of scope for Transports |
| - | - |
| Migration from transport-session models | Application-session meaning |
| Stateless operation | Application state |

A proposal that mentions sessions should therefore say whether it means the transport session or the application session.

**Consequence for implementation.** Transport changes are implemented by the official MCP SDKs. For that reason, the Transports WG works with the SDK WG on three matters: whether a change is feasible, which reference implementations support it, and in what sequence it rolls out.